Before any hiring document gets drafted, a free-form request has to be turned into structured details. For a sample Senior Product Manager opening, those details cover what the role is called, which team or function it sits in, its key responsibilities, its must-haves and nice-to-haves, where it is located, what it pays, how the interviews run and how the offer will be delivered. Claude's extraction of these nine fields is Phase 1 of the worked example in the job-post-builder skill, part of Anthropic's Small Business plugin.